**Q: How can I check the scopes and expiry of the token mcpdo stored, without dumping the token on screen?**

Run `auth/show` with the store URL or a name. In `mcpdo`, the experimental MCP Inspector connection client, it summarizes a stored access token without printing it:

```bash
mcpdo auth/show my-server
```

For a JWT, you get the decoded claims: issuer, audience, subject, client, scopes, and issued-at and expiry relative to now. The signature is not verified, so the output shows what the token claims and doesn't prove the token is authentic. For an opaque token, the command shows the `scope` and `expires_in` values from the token response.